# How to build the Cash & Finance section from Zoho Books

These are the instructions that the business-pulse skill in Anthropic's Small Business plugin gives Claude when Zoho Books is the connected ledger.

1. **Get the organization.** Take `organization_id` from `list_organizations`, because every Zoho Books call needs it. The organisation ID of Zoho Desk is a different one; that connector supplies the support section.
2. **Read cash.** Call `list_bank_accounts` with `filter_by=Status.Active` and add up `current_balance` over the bank and cash accounts. `bcy_balance` holds the same figure in base currency.
3. **Handle the weekly change.** No history endpoint exists, so compare with the figure stored by the prior pulse, or leave the week-over-week delta out.
4. **Read month-to-date revenue.** Call `list_invoices` with `date_start` and `date_end` for the month and `response_option=3`. The result is a count and a summed `total`. State that this is invoiced revenue and not a profit-and-loss (P&L) figure, since Zoho Books exposes no P&L report endpoint.
5. **Read outstanding receivables.** Call `list_invoices` with `status=unpaid` and `response_option=3` for the summed `balance`.
6. **Age the overdue invoices.** Call `list_invoices` with `status=overdue`, sorted by `due_date`. Each item carries `due_days` (text such as "Overdue by 323 days"), `customer_name`, `balance` and `email`. The bucketing by due date is left to Claude.

One rule applies to every ledger, Zoho Books included. Should the cash read come back as an error, an empty response or a "not connected" state, the whole Cash section is marked "n/a — ledger unavailable" with the ledger named, and the pulse carries on with no retry.